The team behind a spreadsheet-modeling assistant chose `claude-opus-5-6` and accepts a backup model only for the occasional turn. After a backup answers, they want the next turn to ask for their chosen model again.

With message threads (beta header `message-threads-2026-08-12`) and server-side fallback on the Claude API, resend the full conversation, including the fallback response and the next message, in a new create request. Change nothing in `model`, `fallbacks`, or the other parameters, and keep the `server-side-fallback-2026-07-01` header. The SDK thread helper takes this route.

The new thread is stored only when the requested model replies. Another fallback answer means another full create request on the following turn. Sticky routing, which can send such requests directly to the fallback model for about an hour, might leave the app uploading the whole conversation every turn.